**Q: I've been burned before by APIs that wipe any field you forget to send. When I update an external key config in the Claude API, do I have to resend the whole thing?**

You don't. The Update External Key endpoint in the Claude API's beta reference performs a partial update, and fields that you omit are left unchanged.

```
POST /v1/organizations/external_keys/{external_key_id}
```

Send only the fields you want to modify, and the rest of the external key config keeps its current values. Note that the method is `POST`, and the path ends with the config's ID. A `POST` to `/v1/organizations/external_keys` with no ID is a different endpoint that creates a new config.